**Inventory for a cluster reviewer: what is sensitive in an MCP tunnel release**

A reviewer asked to approve the Helm chart for MCP tunnels on Claude Platform (research preview) can start before anything is installed. Rendering the chart produces the manifests for inspection, and the command does not vary between programmatic access and manual provisioning:

```bash
helm template mcp-tunnel \
  oci://us-docker.pkg.dev/anthropic-public-registry/charts/mcp-tunnel \
  --version 2.1.0 \
  -n mcp-tunnel \
  -f values.yaml > rendered.yaml
```

The items below are sorted by mode. Programmatic access uses Workload Identity Federation and lets the chart's setup component fetch credentials; manual provisioning (`setup.enabled: false`) has the operator supply them.

| Item | Mode | Handling |
| --- | --- | --- |
| `api.wif.*` values such as `federationRuleId` and `organizationId` | Programmatic | These are identifiers. Their presence in Helm's release-history Secrets poses no risk. |
| Secret `mcp-tunnel` | Programmatic | The setup component creates it, and it contains the tunnel token and TLS private keys. Protect the namespace with the organization's standard practices for Kubernetes Secrets. |
| Token Secret, for example `mcp-tunnel-token` | Manual | It must carry the key `tunnel-token`. |
| Certificate Secret, for example `mcp-tunnel-cert` | Manual | It must carry the keys `tls.crt` and `tls.key`. |
| `data/ca.crt` | Manual | This CA certificate is registered in the Claude Console. |
| `data/ca.key` | Manual | Store it durably and securely; a renewed server certificate is signed with it. |

If a naming convention forces different names on the two manual Secrets, the chart allows that. Renaming the keys inside them is not possible, because the chart reads those exact keys:

```bash
kubectl -n mcp-tunnel create secret generic mcp-tunnel-token \
  --from-literal=tunnel-token='eyJ...'
kubectl -n mcp-tunnel create secret generic mcp-tunnel-cert \
  --from-file=tls.crt=data/tls.crt --from-file=tls.key=data/tls.key
```